**A typo check on every diff, run from npm**

To check changes for typos with one command, `npm run lint:claude`, a project can define this script in `package.json`:

```json
{
  "scripts": {
    "lint:claude": "git diff main | claude -p \"you are a typo linter. for each typo in this diff, report filename:line on one line and the issue on the next. return nothing else.\""
  }
}
```

The prompt sits in escaped double quotes so the script also works on Windows. Feeding `git diff main` through a pipe spares Claude from needing Bash permission to see the changes. The linter here is Claude Code run non-interactively with `claude -p`, and the same wrapping suits a project-specific reviewer.